Lucia manages desktop rollouts for an insurance brokerage. Her team tested the security agent in Claude Cowork last spring, and a new Claude Desktop update is ready. A teammate proposes skipping another test, reasoning that Anthropic would answer for any breakage.

The terms of the endpoint detection and response (EDR) sensor integration, in beta for Team and Enterprise plans, place that duty on the brokerage. An organization that runs EDR software in the Claude Cowork virtual machine is responsible for the software. This includes testing it before deployment and again after any update to Claude or to the EDR software. Anthropic is not responsible for claims that arise from a failure to test.

The organization is also responsible for claims that arise from the EDR software, as described in its agreement with Anthropic. Lucia schedules a retest for this Claude update and for each later update to either product.